A live-auction site wants the first bidder question of the evening answered quickly, so a startup job loads the long lot catalog into the prompt cache by asking for no output. The job reuses the site's normal request builder, which always attaches a 4,000-token reasoning allowance for Claude Opus 4.5. The combination doesn't work.

Two features collide here. Cache pre-warming sends a request with `max_tokens` set to 0. Extended thinking, the deprecated setting made of `thinking.type: "enabled"` and `budget_tokens`, needs a budget of at least 1,024 tokens that is also less than `max_tokens`. No budget fits under 0, so a request with `max_tokens` set to 0 can't have one.

As a result, cache pre-warming doesn't work with extended thinking, and shrinking the 4,000 won't help. While the bidder chat keeps its thinking budget, the developer should plan without pre-warming.